Maintainers of a working Model Context Protocol (MCP) client or server may wonder whether separating request payloads from RPC method definitions broke their implementation. It did not: the separation was designed to be non-breaking for existing implementations, with the format of protocol messages left alone. The proposal behind it is SEP-1319, "Decouple Request Payload from RPC Methods Definition" (created 2025-08-08, status Final). That assurance covers this one proposal as accepted. For authoritative requirements, including anything changed after finalization, the current MCP specification and its changelog apply.